**A Claude API response that stops mid-thought**

When a response ends abruptly and its stop reason reads `stop_reason="max_tokens"`, generation hit the per-response ceiling set in the request. The text has no tidy ending because that limit is invisible to the model: it keeps writing until the API cuts it off. The setting responsible is the `max_tokens` parameter, a hard cap on how many tokens one response may generate.